**If I want old thinking removed, am I forced to have tool results removed too? And does this trimming happen in my code or on Anthropic's side?**

The two are separate. Server-side context editing on the Claude API has two strategies, and each can be configured independently: tool result clearing, identified as `clear_tool_uses_20250919`, and thinking block clearing, identified as `clear_thinking_20251015`. The settings you choose for thinking don't dictate what happens to tool results.

As for location, the work runs in the API, not in your application. The edits are applied before the prompt reaches Claude, clearing specific content from the conversation history. Your application keeps the full, unmodified history. The feature is in beta and needs the `context-management-2025-06-27` header.